A C# client that constructs without complaint and then throws on its first Claude API request may be pointing at a missing profile. In the Anthropic C# SDK v13, a client built with no credential postpones its search of the environment until first use, so error handling placed only around the constructor misses this failure. The search passes over `ANTHROPIC_API_KEY` and `ANTHROPIC_AUTH_TOKEN` when they are empty, as though they were never set, and it throws when `ANTHROPIC_PROFILE` refers to a nonexistent profile.